**Claude Science availability by plan**

Claude Science requires a paid Claude plan. It is in beta, and some Team and Enterprise organizations don't have access to it yet. On those two plan types, a member who can't find the Claude Science plugin should ask an Owner whether Claude Science is on for the organization. The plugin may be absent because it isn't on, or because the beta isn't available to that organization.